`event_deltas[]` is an optional query parameter on the beta Stream Events endpoint for Claude Managed Agents on Amazon Bedrock. Setting it makes the connection receive streaming deltas, `event_start` and `event_delta`, while an event is still being produced and before the event arrives. Its accepted values are `agent.message` and `agent.thinking`. It may be repeated, and previews are sent only for the types requested.

```http
GET /anthropic/v1/sessions/{session_id}/events/stream?event_deltas[]=agent.message&event_deltas[]=agent.thinking
```